A job board feeds employer postings through an automated step that must return the title, location and salary range, and nothing else. A script consumes the result, so an unrequested rewrite or a helpful extra field breaks the import. The developer has spent weeks refining the prompt and wants a model that sticks to it.

Claude Opus 4.8 suits this work because it follows instructions literally and does not infer requests that nobody made. That literalism yields precision and less thrash. It generally performs better in API use cases with carefully tuned prompts, in structured extraction, and in pipelines where predictable behavior is the goal.

The same trait places a duty on the prompt's author. Claude Opus 4.8 won't silently carry an instruction from one item over to another, so a rule meant for every posting in a batch must say "every posting".